Mixing Anthropic's ready-made Agent Skills with one you uploaded takes no special request shape in the Claude Messages API. Short IDs like `xlsx` and `pptx` go with `"type": "anthropic"`, a `skill_...` ID goes with `"type": "custom"`, and `"latest"` works as the version for any entry. Skills run through code execution, so `tools` must carry that tool. The entries all sit side by side in `container.skills`, as these Python SDK arguments for `client.messages.create` show:

```python
container = {
    "skills": [
        {"type": "anthropic", "skill_id": "xlsx", "version": "latest"},
        {"type": "anthropic", "skill_id": "pptx", "version": "latest"},
        {
            "type": "custom",
            "skill_id": "skill_01AbCdEfGhIjKlMnOpQrStUv",
            "version": "latest",
        },
    ]
}
tools = [{"type": "code_execution_20250825", "name": "code_execution"}]
```